**Q: My plan is one Claude call to "think" about the question and a second call with my lookup tool attached. Is that how it's done in Python?**

You don't need the split. On the Claude API, `thinking` and `tools` go into the same `client.messages.create` request. Here it is with adaptive thinking on `claude-opus-5-6`:

```python
client = anthropic.Anthropic()

response = client.messages.create(
    model="claude-opus-5-6",
    max_tokens=16000,
    thinking={"type": "adaptive", "display": "summarized"},
    system=SYSTEM,
    tools=[get_record],
    messages=messages,
)
```

`get_record` is your tool definition (a dict with `name`, `description` and `input_schema`), `SYSTEM` is the system prompt string and `messages` is the conversation so far. The `"summarized"` display setting gives the thinking blocks text to print. A single response can then hold a thinking block followed by a tool call.